**Two checks per response, in order, for threads that use fallbacks**

An agent loop that sends `fallbacks` on a Claude API message thread (beta) needs to test every response before reusing its `id`. Step one asks why the response stopped: a `stop_reason` of `"refusal"` or `"schema_enforcement_failed"` sends you to the recovery for that case. Step two asks which model answered. If it wasn't a fallback model, a regular continue request follows. The evidence that a fallback model did answer is a `fallback_message` entry in `usage.iterations`, which a stream delivers in its final `message_delta` event.